Under the heading **How to revoke**, a linked cloud account's page in Anthropic's Verification Portal explains how to remove the verification access that you granted Anthropic during setup. You can follow those instructions at any time. Doing so doesn't unlink the account, which keeps its link to your Anthropic organization. For an AWS account or a Google Cloud project, there is one cost: you lose the ability to refresh the linked account until you restore the access.